**An MCP server that works in Claude Code but fails in the Office add-in**

Success in Claude Code or Claude Desktop does not show that a remote MCP server will work in Claude for Excel, PowerPoint, Word, or Outlook on a third-party platform. The add-ins call connectors from a browser, with every request coming from `https://pivot.claude.ai`, and the browser discards responses that lack the cross-origin headers. The check that the browser applies, and that those two products don't enforce, is CORS.